A team that moves a report-writing agent to Claude Opus 5 may find that the saved reports, summaries and Markdown files have grown compared with earlier models. The length of files written to disk is its own behavior, distinct from how long the model's conversational answers run. Any product that ships Claude-authored documents should address it in the prompt: tell Claude Opus 5 to size each document to what the task needs, to cover the substance, and to leave out filler sections, redundant summaries and boilerplate. That kind of instruction is called explicit length calibration.